**Q: My new dataset has a different gene list from the atlas model I want to map onto with scArches. Does that matter, and what happens to genes I don't have?**

It matters: the scArches reference in the scvi-tools skill of Anthropic's bio-research plugin labels matching genes to the reference as "CRITICAL". It compares the gene names in `reference_model.adata.var_names` with those of the query (your new data) in `adata_query.var_names`, checks the overlap with `.intersection()`, and then subsets the query to the reference genes.

```python
reference_genes = reference_model.adata.var_names
query_genes = adata_query.var_names

common_genes = reference_genes.intersection(query_genes)
print(f"Overlap: {len(common_genes)}")

adata_query = adata_query[:, reference_genes].copy()
```

For missing genes, the reference notes that they are filled with zeros automatically by `prepare_query_anndata`, the function called in the next step of the workflow.